Responsibility for putting Claude Code in front of engineers at a large payments company fell to its developer infrastructure team, whose job is supplying tooling and platform capabilities that make engineers productive. Scott MacVicar led that team, as Anthropic's customer case study recounts. The company was Stripe, whose financial infrastructure for the internet handles payments for millions of businesses around the world.